**Tool result persistence threshold in Claude Code**

The threshold for persisting tool results to disk was lowered in Claude Code 2.1.51, released February 24, 2026. From that version, any tool result larger than 50K characters was persisted to disk, where the previous limit had been 100K. The stated effects were reduced context window usage and improved conversation longevity.